An analytics engineer is asked by her team what happens between someone typing a business question into Claude and a number coming back, especially when the first query fails. For the WisdomAI plugin, the Claude marketplace listing names five things that its harness does at runtime, where the harness is the layer that applies data access and business definitions to a question. It selects the right context for each question. It enforces row- and column-level security for the person asking. It optimizes execution for the underlying platform. It verifies results, and it repairs failed queries. According to the listing, then, a failed query is something the WisdomAI harness itself repairs, and the security it enforces depends on who asked.